Marcus maintains an internal helpdesk bot for a furniture retailer, and the bot calls the Claude API. One of the retailer's software vendors announces that it now hosts a server exposing its tools over the MCP protocol. Marcus has the vendor's announcement but does not know which part of Claude Platform works with a server like that.

The feature he needs is the MCP connector. It is the Claude API feature for using third-party remote MCP servers with Claude. A remote MCP server is one that a company deploys so that its services and tools can be accessed remotely, which describes what this vendor has launched.

Marcus should review the vendor's server documentation, confirm he has the required authentication credentials, and apply the vendor's connection instructions. For the Claude API side of the work, "MCP connector" is the name to look up.